**Extraction service forces a tool call on every request. What goes in the pre-warm?**

*We send `tool_choice` as `{"type":"tool"}` on one route, `{"type":"any"}` on another, and a third route sets `output_config.format`.*

None of those three can appear in it. A Claude API prompt cache pre-warm uses `max_tokens: 0`, and each of them turns that request into an `invalid_request_error`: `output_config.format`, `tool_choice` of `{"type":"tool"}`, and `tool_choice` of `{"type":"any"}`.

Don't delete all of `output_config` by reflex. The rejected part is `format`, while `effort` should match your real traffic, for example `output_config={"effort": "high"}` if production sends that. Put `cache_control` on the last block shared with the real requests, either the tool definitions or the system prompt, and not on the placeholder user message.